**Q: I work in marketing and barely know what a command line is. Does anyone like me actually use Warp?**

Yes, and Anthropic's Warp case study called it an audience no one expected. It reported marketers and analysts using Warp's terminal as a way into internal CLIs and data tools they otherwise couldn't reach, with an agent handling the parts they don't know. Olivia Johnston, a marketer at Warp, used Warp's agent with Claude to query internal data directly. She got answers in minutes that previously meant filing a request and waiting on the data team's queue. "It can create dashboards and charts for me, then push them up onto our dashboard system so I can share them with everyone else," she said.